An administrator named Kwame would like to know whether engineers mostly use the subagents defined for their projects or ones they set up in their personal Claude Code settings. His plan so far is to send out a questionnaire.

Claude Code's telemetry already answers this. The OpenTelemetry event `claude_code.subagent_completed`, logged when a subagent finishes and returns its result, includes `agent.source`, which says where the agent definition came from. The value is `built-in`, `plugin`, or the settings source that defined a custom agent, such as `userSettings` or `projectSettings`.

Kwame counts events by `agent.source` and compares `projectSettings` with `userSettings`. Those two are examples of settings sources rather than the full list, so his query should allow for other values. The attribute also helps split up agents whose `agent_type` appears only as `"custom"`, since it still shows where each was defined.